**Batch-deleting old user profiles through the Claude API: most went fine, three got `400`. What might those three have in common?**

Check whether they're attached to a workspace. The API refuses to delete a user profile while it's attached to a workspace that hasn't been archived, and every workspace with that profile attached has to be archived before `DELETE /v1/user_profiles/{id}` will go through. You can find them by listing your workspaces and matching the profile's ID in `user_profile_id`.

Think before you script the archiving. It can't be reversed, it stops all requests through the workspace, and you lose access to that workspace's files and batch results. Retrieve or delete that data first.